**Q: My understanding is that gems like `googleauth` are optional for the `anthropic` gem and only loaded when needed. Correct?**

Correct. The `anthropic` Ruby gem's runtime dependencies are four range-pinned gems listed in its gemspec, and `dependency-versions.yml` exercises them across versions. The optional integrations are separate from those four: `aws-sdk-bedrockruntime`/`aws-sdk-core`, `googleauth` and `mcp`. Each is required lazily, inside the helper that needs it. If you use such a helper without its gem installed, you get a `RuntimeError` or `LoadError` whose message names the gem to install. That exception is deliberately outside the SDK's `Anthropic::Errors::Error` family.